**Scheduled tasks and links that need approval**

A Cowork scheduled task that starts on its schedule can't ask you about a link, even if you're at your computer. Unless the task runs in Skip all approvals mode, Claude doesn't fetch the link and continues without the page. To let the task fetch a page, add the page's full address to the task's prompt. This covers tasks on your computer in the latest Claude Desktop. Earlier versions and cloud tasks can differ, and deployments with an organization's own model provider aren't covered.